At a toy maker, a developer has a second machine almost ready to serve Claude's inventory lookups. One credential is missing, and he doesn't know whom to ask or where it goes.

The missing piece is the connect token for the company's MCP (Model Context Protocol) tunnel in Claude Enterprise. For an added Docker Compose host, he asks an Owner, meaning someone with the Owner or Primary Owner role, for a connect token named for this host.

Working from the deployment directory on the new machine, he stores the token in `data/connect-token`, with owner and group `65532` and mode `0400`. This step comes after the first host's files are copied and the TLS files are protected, and before `docker compose up -d` starts the stack. A listing of the file with the current time and a size above zero confirms the write.